Anyone checking the terms for Anthropic's financial advisor plugin will find that the Apache License, Version 2.0 applies. Copyright is held by Anthropic PBC and dated 2026. These terms cover Claude for Financial Advisors, published on GitHub as `anthropics/claude-for-financial-advisors`, a reference implementation that is provided AS IS, without warranty.